**Q: I allowlisted `microsoft365.mcp.claude.com`, so the network can't be what's blocking the remote Microsoft 365 connector in Claude Desktop on 3P. Right?**

It still can be. Allowing the host is not always enough when a firewall or secure web gateway filters traffic by application. Such equipment can classify the connection from Claude Desktop as Model Context Protocol (MCP) traffic and block it, even though the hostname is on your allowlist.

If your equipment filters by application, add a rule that allows MCP traffic to the connector service's host. That host is `microsoft365.mcp.claude.com`, or your deployment's own connector hostname if it differs. The rule is needed in addition to the outbound HTTPS allowance for that host.